# Test plan: a wrapper that adds `fallbacks` to `claude-fable-5-2` calls

The wrapper under test uses the Python SDK to attach the Claude API's beta `fallbacks` parameter, which has the server retry a declined request on another model within one call. These cases cover the rules that the wrapper has to respect.

| # | Input | Expected result |
|---|---|---|
| 1 | Array `[{"model": "claude-opus-4-8"}]` with `server-side-fallback-2026-06-01` | Allowed |
| 2 | The same array with `server-side-fallback-2026-07-01` | Allowed |
| 3 | Scalar `"default"` with `server-side-fallback-2026-07-01` | Allowed |
| 4 | Scalar `"default"` with `server-side-fallback-2026-06-01` | Blocked, because the scalar needs the July beta |
| 5 | Any other `server-side-fallback-*` string | Blocked, because the API answers with HTTP 400 |
| 6 | Request bound for the Batches API | `fallbacks` removed, because that API rejects it |
| 7 | Final response with `stop_reason: "refusal"` | Reported as unanswered |

Cases 1 to 5 reduce to one local check:

```python
JUNE = "server-side-fallback-2026-06-01"
JULY = "server-side-fallback-2026-07-01"

def pair_is_valid(fallbacks, beta):
    if fallbacks == "default":
        return beta == JULY
    return beta in (JUNE, JULY)
```

An allow-list suits case 5 better than a prefix match. The API recognizes exactly two values in this family, so a string that merely starts with `server-side-fallback-` proves nothing.

Case 7 guards against the assumption that enabling fallbacks guarantees an answer. A refusal on the final response means that `claude-fable-5-2` declined and so did every fallback model after it:

```python
if response.stop_reason == "refusal":
    if response.stop_details:
        print(response.stop_details.category, response.stop_details.explanation)
```